**"Knowledge graph construction with Claude" (Claude Cookbook)**

"Knowledge graph construction with Claude" is a Claude Cookbook guide from Anthropic, published on March 23, 2026. It shows how to turn unstructured text into a knowledge graph, a structure in which entities are nodes and typed relations are edges. Claude does four jobs in it: extracting entities, mining the relations between them, deduplicating entities that appear under several names, and answering multi-hop queries over the finished graph. The example code is Python and uses the `anthropic` SDK.